**Need the ML-DSA key details for Anthropic's transparency log: hash, fingerprint, start date.**

For the Access Transparency log (beta, Compliance API), the published values are:

| Item | Value |
| --- | --- |
| Key hash | `acf4766b` |
| SHA-256 fingerprint | `acf4766bb0f726acbfadbd97c1234eaafdc2ff8442dbc7e56f4b8ac8528d336a` |
| Algorithm | `ml_dsa_65` |
| Signing since | 2027-02-05 |

The key hash is the 4-byte selector that ties a checkpoint's signature line to its key. From 2027-02-05 this key signs alongside `1dff5fe4`, the `ecdsa_p256_sha256` key, so checkpoints served from then on have one signature from each. Expect a difference in timing between the two places you might look. The fingerprint is in Anthropic's published table, while the `log_keys` array from `GET /v1/compliance/transparency_log/keys` lists the key once it starts signing.